**Got `previous_message_not_found`. What did I change in my prompt?**

Possibly nothing, because this result is not evidence that your request changed. Cache diagnostics on the Claude API compares your request with a stored fingerprint (hashes and token-count estimates) of an earlier one. `previous_message_not_found` means no fingerprint exists for the `previous_message_id` you supplied, so no comparison took place.

There are three typical explanations. The earlier request omitted the `diagnostics` object, it came from a different workspace, or too much time has passed since it was sent.

Include the `diagnostics` object on every turn, including the first with `"previous_message_id": null`, and keep consecutive turns close together in time.